Spreadsheets go in, formatted budget reports come out: that is how a city parks department uses its agent on Kubernetes. The developer preparing the next upgrade has a checklist of images to build and wonders whether moving those files around depends on one that isn't listed yet.

It does. In self-hosted Claude Managed Agents on Kubernetes, a deployment that uses the Files API to copy files in and out of sandboxes relies on an image named `cma-filesync`. Sandbox pods can't start without it, so a missing image blocks the sandboxes themselves and not only the file transfers.

On every upgrade, build `cma-filesync` from the new release's archive and push it. The developer adds that line to the checklist, placed among the tasks finished while the old release is still running.